**Q: Does the Claude API accept calls made directly from a browser at all? I thought they were always refused.**

It can accept them, under a condition. A request sent straight from a browser is a cross-origin (CORS) request, and the Claude API takes it only if it carries this header:

```
anthropic-dangerous-direct-browser-access: true
```

With the TypeScript SDK, setting `dangerouslyAllowBrowser` to `true` makes the SDK send that header for you.

Two cautions apply. Anyone using the page can read a credential in its code, so web apps should call from a back end; the TypeScript SDK guide's Runtime support part covers when exposing a key is acceptable. Also, some organization and workspace settings block browser requests even when the header is present.